Tomás leads a small mobile team and has a review checklist ready in his notes. He wants to give it to Claude Code in a reusable form, but he is staring at an empty file and does not know what goes first.

He is writing a Claude Code skill, which lives in a file named `SKILL.md`. The file opens with frontmatter, a YAML block between two `---` lines that holds the skill's name and description:

```yaml
---
name: pr-review
description: Reviews pull requests for code quality. Use when reviewing PRs or checking code changes.
---
```

Everything beneath that block is the actual instruction text. Tomás puts his review checklist there. The same space can hold formatting preferences or anything else Claude needs to know to do that task.